**One route for all traffic, with one exclusion**

To simplify its routing, a fitness-coaching app built on Claude plans to send every request from an approved gym chain down a single path. Most messages concern workout plans. A planned integration with a physical therapy partner, however, would add protected health information to some prompts.

The single path in this design is the Claude Platform workspace that has Enterprise Frontier Safeguards (EFS) turned on, and those prompts cannot use it. Protected health information is never to be sent to a workspace with EFS on. The rule is stated without exceptions, so it covers the gym chain's traffic even after Anthropic approves the chain's user profile for EFS. It applies equally to the test requests used to check the setup. The developer has to keep such content out of that workspace before the integration ships.